Two code paths live side by side in a garden-planning app written in C#. Planting tips stream from `client.Messages`, and an experimental layout advisor streams from `client.Beta.Messages`. Copying the first loop to build the second, the developer wonders whether the object that gathers the finished reply can be the same kind in both.

The Claude API C# SDK has a separate type for each. An aggregator collects stream events as they are read so that the SDK can build the final message, and the right one depends on where the stream comes from:

- Streams from `client.Messages` use `MessageContentAggregator`.
- Streams from `client.Beta.Messages` use `BetaMessageContentAggregator`.

So the planting tips keep `new MessageContentAggregator()`, and the layout advisor is collected with `BetaMessageContentAggregator`. On either path the events should be gathered during the one read, because each pass over a stream sends a new request.